**My teammate says `rollout status` will catch any bad value before users notice. Does that hold for `networkPolicy` settings on a Claude Enterprise MCP tunnel?**

It doesn't. On Kubernetes, an edit to the tunnel's egress policy, or to any other `networkPolicy` value, takes effect on the pods that are already running, and it does so immediately. It doesn't wait for new pods to roll out. If an egress rule is wrong, the running pods lose their connections before `kubectl -n mcp-tunnel rollout status deployment/mcp-tunnel` or any other rollout check gets a chance to tell you something.

So the review has to come earlier. Check the egress rule or other `networkPolicy` change before you deploy it, whether you deploy with Helm, Argo CD, `kubectl apply` or Kustomize.